An MCPToolset, written as `"type": "mcp_toolset"` in `tools`, is needed for every server when the MCP connector (beta) connects a Claude Messages API request to several remote Model Context Protocol (MCP) servers. Each server gets a definition in `mcp_servers` with its own `url` and `authorization_token`, and a corresponding toolset. The request also sends one `mcp-client` beta header.

```json
{
  "mcp_servers": [
    {"type": "url", "url": "https://mcp.example1.com/sse", "name": "mcp-server-1", "authorization_token": "TOKEN1"},
    {"type": "url", "url": "https://mcp.example2.com/sse", "name": "mcp-server-2", "authorization_token": "TOKEN2"}
  ],
  "tools": [
    {"type": "mcp_toolset", "mcp_server_name": "mcp-server-1"},
    {"type": "mcp_toolset", "mcp_server_name": "mcp-server-2"}
  ]
}
```